A business that wants Anthropic to run its shopping agent while its commerce data stays on its own side can host an MCP server in front of that data. The hosted agent then learns only what the server hands back, call by call. Running the loop and holding the session fall to the Managed Agents API (beta), while skills, prompt and tool contracts come from Anthropic's commerce-agents repository on GitHub. The files for this setup live in that repository's `shopping-agent/managed-agents` directory.